**Is "too complex for compilation" pointing at an unsupported keyword?**

*I've combed my strict tool definitions for `oneOf`, `not` and `minimum` and found none. The Claude API still answers 400 with `Schema is too complex for compilation.` What am I missing?*

That message is about size, so hunting for a banned keyword won't explain it. Structured outputs have internal limits on how large the compiled schemas can be, and your request went over them: the combined complexity of its schemas is more than the API can compile efficiently.

Counting tools won't rule it out either. A request can hit this error while staying within the explicit limit of 256 tools with `strict: true`. Reduce the complexity of the schemas you send. Some limits differ on Claude 5.5 and earlier models.